Jin is taking Secured Transactions from a professor who taught Contracts for years. Every old final Jin can find is a Contracts exam, and he is unsure whether they tell him anything useful.

The exam-forecast skill in Anthropic's claude-for-legal law-student plugin asks at intake whether past exams come from the same course or from different courses by the same professor, because the answer changes what can be learned. According to the skill, some patterns transfer across courses: the professor's question style, and the ratio of policy questions to doctrine questions. Subject-specific patterns do not transfer. Jin's Contracts exams can therefore suggest how this professor tends to ask questions and how much policy discussion appears, but the share of points given to particular Contracts topics says nothing reliable about the subject weights on his Secured Transactions final.